**Q: I applied to the Cyber Verification Program and the expected review time has come and gone. Should I submit again or open a support ticket?**

Neither is needed. When a review for Anthropic's Cyber Verification Program (CVP) runs past its target time, you don't have to reapply or contact support. Anthropic will email you, either with a decision or with a request for more information, so watch your inbox.

To see where things stand in the meantime, sign in to the Verification Portal, where CVP applications are submitted, open Programs, and choose "Cyber Verification Program." Your status is shown there.